**Design note: generating the Anthropic CMEK policy statement from a workspace list**

*Context.* Our AWS KMS key serves as the customer-managed encryption key (CMEK) for several Claude Platform workspaces, and we limit it to named ones. We want to build the `AllowAnthropicCMEKCrypto` statement from a template instead of editing it by hand.

*Constant parts.* The template fixes the grant. It allows `kms:Encrypt` and `kms:Decrypt` for Anthropic's role, and `Resource` stays `"*"`:

```json
"Sid": "AllowAnthropicCMEKCrypto",
"Effect": "Allow",
"Principal": {
  "AWS": "arn:aws:iam::915198916910:role/anthropic-cmek-client-us"
},
"Action": ["kms:Encrypt", "kms:Decrypt"],
"Resource": "*"
```

*Variable parts.* Two inputs fill the same statement's condition block:

```json
"Condition": {
  "StringEquals": {
    "kms:EncryptionContext:anthropic:org_uuid": ["<ORGANIZATION_UUID>"]
  },
  "StringEqualsIfExists": {
    "kms:EncryptionContext:anthropic:compartment_uuid": ["<COMPARTMENT_UUID>"]
  }
}
```

The Anthropic organization ID sits under `StringEquals`. Compartment IDs, which identify workspaces to the policy, sit under `StringEqualsIfExists`. The template always emits arrays, even for one value, and the compartment array must hold every workspace that uses the key, because an unlisted workspace can't use it.

*Source of the IDs.* For each workspace on our list, we take `compartment_id` from the Get Workspace endpoint's response.

*Ordering.* A compartment ID has to reach the policy before the key is attached to that workspace. Provisioning therefore creates a new workspace without the key, reads its ID, updates the policy, and attaches the key last.

*Known limit.* The generated statement replaces the existing one with the same `Sid`. A key that already protects data needs one more statement, which this template does not produce.